**How to open and update a matter in LawVu from Claude**

The LawVu integration for Claude does more than read records. LawVu's marketplace listing says users can create new matters or intake requests, update a matter's status, and create tasks without leaving Claude. A matter is LawVu's record of a piece of legal work, and the integration exposes a set of named tools for working with one.

1. Ask Claude in plain language to open a new matter. The listed tools for this are `create_matter` and `get_matter_creation_schema`.
2. Pull the record back up later with a request that Claude can serve through `get_matter`. The tool list also includes `join_matter`.
3. Record progress. `add_matter_status_message` posts a status message on a matter, and `delete_matter_status_message` removes one.
4. Keep legal notes with the matter through `create_matter_legal_note`; the matching removal tool is `delete_legal_note`.
5. Discuss the matter in a thread. `create_matter_conversation` starts a conversation and `create_matter_conversation_message` adds to it, while `delete_matter_conversation` and `delete_matter_conversation_message` take them away again.
6. Create follow-up tasks with `create_task`.

Every one of these steps runs under the limits of the person making the request. LawVu states that Claude's access is scoped to that user's own permissions and record access in LawVu, and that the connection provides a full audit trail.